Aisha maintains the automation that keeps her company's Claude configuration for Slack up to date. Her job edits most of the configuration groups without trouble, but one of them refuses her change, and she asks whether different code would get it through.

The groups she edits are Bundles in the beta Claude Tag organization API, and the refusal carries HTTP status 400 with the error code `bundle_attachment_not_supported`. That code means the Bundle has an attachment that this API does not support editing. As a result, the Bundle can be changed only in claude.ai. The `details` value is a `BetaBundleAttachmentNotSupportedErrorDetails` object, which holds only `error_code: "bundle_attachment_not_supported"`.

Rewriting the request will not help, because the cause is the attachment on the Bundle. Aisha makes the change for that Bundle in claude.ai.